**"Not found" or "needs a GitHub sign-in" for a plugin source**

When a marketplace validation report lists an outside plugin source as not found, or says it needs a GitHub sign-in, the source may be private: sources outside the marketplace are retrieved from GitHub with no credentials. A note that a source will be checked at actual synchronization means it lives on a host other than GitHub and was not retrieved. Both results come from Validate Plugin Marketplace Repository (`POST /v1/organizations/plugin_marketplaces/validate_repository`), the Claude Enterprise Plugins API check for claude.ai marketplaces.